**One at least, a hundred at most**

Between 1 and 100 is the workable count for the name-to-server mappings in a Claude Enterprise MCP tunnel. Zero is too few for the tunnel stack. With more than 100, the tunnel client is unable to connect, which takes down every mapping it has, old ones included. Each mapping is written on a single line, for example `docs: http://docs-mcp.example.corp:8080`, with a name made of lowercase letters, digits, and hyphens. These lines are called routes.